Curative's best practice for auditing hundreds of thousands of agent messages has three parts: log everything, put a judge agent on every outbound message, and have Claude Code sample the runs. Curative is an employer health insurer whose agent Gwen negotiates provider contracts on Claude. Its judge is a separate agent running on Haiku that reads every communication before it is sent and returns a blocked message with the reason.